The prompt `Trust this plugin directory?` appears when Claude Code is asked to create or run evals in a plugin directory it doesn't already trust; type `y` to continue. If you accepted it during `claude plugin eval init`, the suite starts immediately, whereas someone who wrote the cases manually is asked at the first run. After that, all cases in `evals/` run, and each finished run prints its score and grader verdicts. The command for this, issued at the plugin root, is `claude plugin eval .`.